# Questions and answers about the four EFS features

These answers are for platforms that offer Enterprise Frontier Safeguards (EFS) to their customers through the Claude API. A customer's EFS record is the `programs.efs` object on their user profile.

**What does an approval actually cover?**
The `features` field answers that. It holds four named features, and each has a `status` of `active` or `inactive`. An approved profile looks like this:

```json
{
  "status": "active",
  "features": {
    "data_retention_exemption": { "status": "active" },
    "cmek": { "status": "active" },
    "storage": { "status": "active" },
    "human_review_exemption": { "status": "active" }
  }
}
```

**Which feature concerns encryption keys?**
That is `cmek`. It lets the customer's traffic use an encryption key held by the platform or by the customer.

**Does the bucket have to belong to the customer?**
No. With `storage`, the traffic can use a bucket that either party holds: the platform or the customer.

**What do the two exemptions allow?**
They cover different things. `data_retention_exemption` lets the customer's traffic use models that normally require data retention. `human_review_exemption` lets it use a workspace where Anthropic Human Review is turned off.

**Anthropic approved a customer moments ago. Why might a feature not be `active` yet?**
Activation isn't always immediate. For a customer whom the platform marked for EFS, all four features usually switch to `active` within seconds of approval, but the switch can take a few minutes. Retrieve the profile again shortly with `GET /v1/user_profiles/{id}` before treating the feature as missing.